A real-estate analyst's agent pulls listing after listing through tools and should condense its history automatically at 100,000 input tokens. In the TypeScript SDK for Claude API version `2026-10-21` (`@anthropic-ai/sdk` 1.0.0), server-side compaction does this job. It is a beta feature that summarizes the conversation inside the API, and it replaces the tool runner's removed `compactionControl` option.

```typescript
// Before
const runner = client.beta.messages.toolRunner({
  // ...
  compactionControl: { enabled: true, contextTokenThreshold: 100_000 }
});

// After
const runner = client.beta.messages.toolRunner({
  // ...
  betas: ["compact-2026-01-12"],
  context_management: {
    edits: [{ type: "compact_20260112", trigger: { type: "input_tokens", value: 100_000 } }]
  }
});
```

The old `contextTokenThreshold` number moves into `trigger.value`. Check it while moving it, because the trigger must be at least 50,000 tokens. A smaller threshold from the old code has to be raised.